The result of `server/discover` describes a Model Context Protocol (MCP) server in protocol version `2026-07-28`. In this sample response, the result is marked complete, lists the accepted versions and the server's capabilities, and identifies the server in `_meta`. Two caching fields close it: `ttlMs`, a freshness hint in milliseconds, and `cacheScope`, which indicates who may reuse the response.

```json
{
  "jsonrpc": "2.0",
  "id": 1,
  "result": {
    "resultType": "complete",
    "supportedVersions": ["2026-07-28"],
    "capabilities": {
      "tools": {
        "listChanged": true
      },
      "resources": {}
    },
    "_meta": {
      "io.modelcontextprotocol/serverInfo": {
        "name": "example-server",
        "version": "1.0.0"
      }
    },
    "ttlMs": 3600000,
    "cacheScope": "public"
  }
}
```